**What fields go in a `tool_result` block?**

A `tool_result` block is how you return a tool's output to the Claude API. Set `type` to `tool_result` and set `tool_use_id` to the `id` of the `tool_use` block you are answering. The `content` field carries the tool's output and is optional. The `is_error` field is optional too; make it `true` when the tool failed or the call was invalid. The block travels inside a `user` message. A successful result for a weather lookup looks like this:

```json
{
  "role": "user",
  "content": [
    {
      "type": "tool_result",
      "tool_use_id": "toolu_01A09q90qw90lq917835lq9",
      "content": "15 degrees"
    }
  ]
}
```